In Claude API prompt caching, the `cache_control` breakpoint marks how far into the rendered prompt a cache entry extends. When many requests open with the same large fixed preamble, such as few-shot examples, retrieved docs or instructions, and differ only in the final question, the breakpoint belongs at the end of the shared portion. Putting it at the end of the whole prompt is a mistake: each request then writes its own distinct cache entry, and nothing is ever read.